**Briefing: cache diagnostics on the Claude API**

Anthropic announced in its Claude changelog that cache diagnostics is out of beta on the Claude API. The entry sums up the feature's purpose in one line: "See why a prompt cache missed, now out of beta on the Claude API." It is filed under the Engineering department and the API account type.

**What problem does it address?**

Two terms help here. The prompt prefix is the opening portion of a prompt, and a cache miss is a request that the prompt cache did not serve. When a long prompt misses the cache, a developer with no other information has to guess which part of it changed.

**How does it work?**

According to Anthropic, cache diagnostics compares consecutive requests and finds where the prompt prefix diverged, meaning the point at which one request's prefix stopped matching the other's. The developer can then see why the cache missed and does not have to guess at what changed.

**How is it turned on?**

The feature is opt-in. Leaving beta did not remove that step: a developer who wants cache diagnostics includes the `diagnostics` object on a Messages request to the Claude API.